A turn that breaks after an application rebuilds the assistant message may trace back to a type check. If the code retains Claude's reasoning only where a block's type equals `thinking`, a second reasoning type disappears silently. That type contains no text, just encrypted data, and the Claude API can produce it when safety redaction covers part of the reasoning. Its name is `redacted_thinking`. Resending the response's `content` unchanged keeps it in place.